Connecting an LLM application to outside data sources and tools is the job of an open protocol called the Model Context Protocol (MCP). A person who wants Claude Desktop to use a tool or data source through a server on their own computer is relying on this protocol. Such a server is known as a local MCP server, and Claude Desktop can install one through a packaged desktop extension.